The HIPAA configuration is an organization setting in Claude Enterprise. Applying it brings Claude Code (local mode) and Cowork (local mode) under the Business Associate Agreement (BAA) that the organization has with Anthropic. A session counts as local mode when it runs on a member's own computer in one of three places: Claude Code in the terminal, Claude Code in the Code tab of Claude Desktop, or Cowork in Claude Desktop. The organization's Primary Owner applies the configuration on a HIPAA-ready Enterprise plan.